**Putting a per-call ceiling on advisor thinking and text**

To bound everything an advisor model generates in one consult, counting its thinking as well as its text, place the limit inside the tool entry and not at the top level of the request. The field is `max_tokens` in the definition of Claude Platform's beta advisor tool, through which an executor model gets guidance. It is available in the Messages API but not in Managed Agents. In Python, with `claude-opus-5-6` advising:

```python
tools = [{"type": "advisor_20260301", "name": "advisor", "model": "claude-opus-5-6", "max_tokens": 2048}]
```